Inside Claude Managed Agents (beta), performance optimizations come as part of the harness, the pre-built software that runs Claude as an autonomous agent in managed infrastructure. Two of them are prompt caching and compaction, and the harness includes other optimizations as well. Their aim is agent output that is both high in quality and efficient. Because the support is built in, it arrives with the harness alongside the agent loop and tool execution.